Kenji runs a build-repair agent written with the Claude Agent SDK in Python. It needs shell access, yet he wants a record of each command, and he wants destructive ones stopped. So far he reads the output afterwards, when it is too late to intervene.

Hooks solve this. A hook is a callback that fires at a specific point in the agent loop, and hooks can audit, block or transform tool calls before they execute. Kenji uses the `PreToolUse` hook, which fires before a tool runs and is available in both the Python and TypeScript SDKs. When it rejects a call, the tool does not execute and Claude receives the rejection message instead.

For tighter control he pairs hooks with permissions, which lock down tool access. Hooks run in his application process, so they consume none of the agent's context window.